**The Audience, Client and Subject checks**

Three consecutive checks in Enterprise Managed Auth for Claude connectors (Team and Enterprise plans) examine claims in the identity assertion, the signed JWT sent to the authorization server. Audience: `aud` is the authorization server's `issuer`, exactly as published, either as a string or as an array holding one element, such as `["https://auth.example.com"]`. Client: the `client_id` claim equals the `client_id` sent in the same token request. Subject: the assertion contains a `sub` claim.